**How do I tell which beta value the Claude API rejected?**

*Sending several comma-separated betas in `anthropic-beta`, got a 400. Do I have to remove them one at a time to find the bad one?*

Read the error message first, because it names the offending value in backticks. When a request to the Claude API sends the invalid beta name `invalid-beta-name`, the `400` response carries this text in `error.message`:

```text
Unexpected value(s) `invalid-beta-name` for the `anthropic-beta` header. Please consult our documentation at platform.claude.com/docs or try again without the header.
```

Whatever appears after "Unexpected value(s)" is what the API didn't accept in the `anthropic-beta` header, the header that enables experimental features. The message suggests two ways forward: check the documentation at platform.claude.com/docs for the exact beta name, or send the request again without the header.